A department head is reviewing a stack of math quiz questions written by colleagues. She has little time and wants to know where accidental second correct answers tend to hide.

Anthropic's k12-check-for-understanding skill names four recurring sources of a second defensible answer in a multiple-choice item and calls them worth checking directly. They belong to Gate A, its test that every item has exactly one defensible answer.

The first is factor order, since `a × b` and `b × a` are the same number. The second is equivalent forms, such as `1/2` and `0.5` both appearing as options. The third is a right verdict reached by invalid reasoning, where several statement choices share the correct conclusion and differ only in justification. The fourth is rounding, units or unstated precision, where the question never fixes how exact the answer must be.